**Offboarding a contractor from one Claude workspace. Python call?**

Use `members.remove` in the Anthropic Python SDK, authenticated with Admin API credentials such as an `org:admin` access token. The user ID is positional, and the workspace is named with `workspace_id`:

```python
import anthropic

client = anthropic.Anthropic()

removed_member = client.organization.workspaces.members.remove(
    "user_01WxYzAbCdEfGhJkMnPqRsTu",
    workspace_id="wrkspc_01JwQvzr7rXLA5AGx3HKfFUJ",
)
print(removed_member.user_id)
```

The response object carries the `user_id` of the person you removed, which suits an offboarding log. If you authenticate with `ANTHROPIC_AUTH_TOKEN`, unset `ANTHROPIC_API_KEY` first. Organization admins and billing members can't be removed from workspaces while they hold those organization roles.